**Test plan: keeping a Python harness for Claude Fable 5.1 append-only**

The rule under test is that every assistant turn returns to the Claude API as received, thinking blocks included, and that the history grows only at its end. An edit to earlier content fails the prefix check, which validates a thinking block against everything that precedes it.

**Test 1: compare captured requests.** Record the exact request bodies over a few normal turns, then check each consecutive pair.

```python
def assert_append_only(requests: list[dict]) -> None:
    for before, after in zip(requests, requests[1:]):
        assert after.get("system") == before.get("system")
        assert after.get("tools") == before.get("tools")
        count = len(before["messages"])
        assert after["messages"][:count] == before["messages"]
```

**Test 2: let the API report the edits.** Run a session with `thinking.block_binding.prefix_mismatch_behavior` set to `"drop_block"` and log `input_transformations`. In this mode the API drops invalid blocks. Send the `thinking-binding-controls-2026-08-01` beta header, which the setting requires.

**Test 3: fail loudly.** Repeat the session with the value `"error"` and the same header. A block that fails the prefix check now gets the request rejected with a 400 error, which the test runner can catch.

**An edit to look for.** Some harnesses insert a reminder for one turn and strip it on the next. That fails the prefix check and invalidates the prompt cache from the changed point onward. Send the reminder as a turn-scoped system message, a beta feature that needs the `mid-conversation-system-clear-at-2026-08-21` header:

```python
messages.append({"role": "user", "content": tool_results})
messages.append(
    {"role": "system", "content": REMINDER, "clear_at": "next_user_message"}
)
```

Leave earlier copies where they are. The API clears them once a later user message exists, and Test 1 still passes.